**Decision guide: Claude Code refused to launch a pull request ultrareview**

Ultrareview is Claude Code's cloud review. For `/code-review ultra <PR#>` and `claude ultrareview <PR#>`, the repository is cloned in the cloud with the GitHub account connected to your Claude account. Claude Code asks the server about that account's access before creating the session and refuses the launch when the clone would fail. The refusal costs neither a free run nor usage credits. The wording of the message tells you which fix applies.

**The message says none is connected (or the connection expired).** Your Claude account has no working GitHub connection. Either of these repairs it:

* Run `/web-setup`, which connects your GitHub CLI login to your Claude account.
* Connect an account at https://claude.ai/connect-github.

Allow a minute after connecting, then rerun the review.

**The message says `Your connected GitHub account can't see <owner>/<repo>`.** An account is connected, but it can't read the pull request's repository. The usual causes are that the Claude GitHub app isn't installed on the owner, that the app wasn't granted this repository (web-connected accounts need it for private repos), or that a different GitHub account is connected.

* If your local `gh` CLI can read the repository, run `/web-setup` to connect that login.
* The other route is installing the app at https://github.com/apps/claude/installations/new.

Rerun the review after the change.

**`/web-setup` isn't available in your session.** The messages then leave the command out. The first names only the claude.ai link, and the second names only the app install.